**Q: Why am I seeing several copies of our local MCP server running since it started showing forms in Claude Desktop on 3P? Each copy eats a license seat.**

That's how form support works in Claude Desktop 20.12914.0 or later. After the first tool call in which a local (`stdio`) server from `managedMcpServers` asks the user a question with a form, every task, chat, and Code session using the server launches its own process. Should a second process quit right as it starts, Claude Desktop carries on with the first one, and forms still fail.

Since extra copies cost you licenses, open the entry's `toolPolicy`, the per-tool permission setting, and set each tool that shows such a form to `blocked`.